**What are the exact Docker Compose commands to replace the key that signs workers' tokens in self-hosted Claude Managed Agents?**

This is needed if you rotated the encryption key over a possible leak. During the upgrade, right after the database backup, run these from the old Compose directory:

```bash
docker compose stop cma-server

echo "DELETE FROM store_config WHERE key = 'worker_token_key';" \
  | docker compose exec -T postgres sh -c 'psql -U "$POSTGRES_USER" -d "$POSTGRES_DB"'
```

On 0.15.0 or earlier, the service to stop is `cma-onprem`. Every server must be stopped before the delete. The new release creates another key at startup.

If you've already upgraded, stop running work first, run both commands, and start the new release again, using the running stack's directory throughout.